**`image:` lines in Wolfram Alpha LLM API results**

An `image:` line is how the Wolfram Alpha LLM API represented visual content in the example output of the Claude Cookbook's Wolfram Alpha recipe (April 3, 2024). Each such line carried a URL on a wolframalpha.com host, and no image data was embedded in the result. In the population example, these lines appeared under three headings: `Flags:`, `Locations:` and `Wikipedia page hits history:`. Because the recipe's Python code sends the response to Claude as a string, Claude received those URLs as part of the text.